**Q: I'd like to try Coefficient SuperAgent this week, but I'm not sure our team has hooked anything up yet. What do I need before I can start?**

Two things are required. You sign in to Coefficient SuperAgent with your work account, and your workspace must have at least one connected data source, meaning a system such as Salesforce, HubSpot or Snowflake that SuperAgent can draw answers from. If your team hasn't connected one yet, SuperAgent can give you the link to do it. Keep in mind that this Claude marketplace data agent connects only to systems your admin approves.